**Q: New here. Our self-hosted Claude Managed Agents server uses single sign-on, and I need to send a pause request from my terminal. Where does the token come from, and where do I put it?**

Get it from the terminal login command. Add `-print-env` and the command prints a token. Give the command either the server's `https://` address or a port forward to `127.0.0.1`.

Then work in a terminal that points at your server. Unset `ANTHROPIC_API_KEY` there, and set `ANTHROPIC_AUTH_TOKEN` to the printed token:

```bash
unset ANTHROPIC_API_KEY
export ANTHROPIC_AUTH_TOKEN="<the printed token>"
```

Your HTTP requests then carry `Authorization: Bearer $ANTHROPIC_AUTH_TOKEN` in place of the `x-api-key` header. For pausing an agent, the token must belong to an administrator or to the agent's creator.